The advisor tool on the Claude API gained a `max_tokens` parameter on June 2, 2026. It is set on the advisor tool's own definition in the request's `tools` array, at this path:

```
tools[].max_tokens
```

The value caps the output of the advisor model, the model that produces the advice, and it applies to each call. A cap reduces both latency and output token cost. It was introduced for workloads that don't need full-length advisor responses.